**What evidence does TAMKO point to that its AI investment is paying off?**

CEO David Humphreys told Anthropic that the payoff for TAMKO Building Products shows up "in the plants and on the balance sheet." He listed four results: a plant the roofing manufacturer doesn't have to build, five more points of uptime, millions of dollars taken out of inventory, and a new shingle developed in half the time. Humphreys added one more sign from the software side. TAMKO has retired three software tools because Claude now does their work.